**Q: How does the Small Business plugin's inbox skill tell a bill from a receipt, and why does it care so much?**

The test used by the inbox-manager skill in Anthropic's Small Business plugin is whether the money has moved. A bill asks for money that has not moved yet, and shows signs such as an invoice number, a due date, an amount owed, or payment instructions. A receipt confirms money that already moved. Receipts are generally handled and filed, while bills go to the `ap-processor` skill; a receipt over the owner's threshold goes to `ap-processor` as well. The distinction matters because, as the skill warns, getting it backwards means a bill sits in the archive until it goes past due.